Personalised feedback on past training is available by asking Claude to analyse a logged gym workout history. A user might write, "Based on my past 20 workouts on Hevy, what tips can you give me to improve?" The plugin that supports this kind of analysis is Hevy, listed in the Claude marketplace and named after the mobile workout tracking app that holds the history.